**Q: Who in our organization do I ask for the credential that a new Docker Compose host uses to join our Claude Enterprise MCP tunnel, and where does it live on disk?**

The credential is called a connect token. Ask an Owner, which here means someone with the Owner or Primary Owner role, and have the token named for the host that you're adding.

Working from that host's deployment directory, store the token in `data/connect-token`, with mode `0400` and owner and group `65532`. This step comes after you copy the first host's files and protect the TLS files, and before you start the stack with `docker compose up -d`.